**Decision guide: which piece of a Claude Cowork brand setup do you need?**

A design team that wants on-brand output from Claude Cowork has several features to choose among, and each one answers a different need.

**You want rules that people can invoke again and again.** Ask for a skill by name. Requesting "a shared skill called /on-brand" yields a reusable command, while requesting "brand guidelines" yields a one-time answer.

**You maintain the brand system and the guidelines keep changing.** Create a project from the folder that holds the brand documents, so that updates to the guidelines flow through.

**Your tokens ship as a package.** Add the GitHub connector, a link that lets Claude work directly with that tool. It is optional, and it lets Claude read the design-tokens package so the skill stays in sync with what ships.

**Colleagues want to see what the skill enforces today.** Have Claude publish a brand-compliance summary as an artifact:

```text
Publish a one-page summary of what /on-brand enforces as an artifact for the whole company.
```

Ask again whenever the skill changes so that the summary shows the latest guidelines.

**You want the skill to follow the brand without anyone filing a ticket.** Use a scheduled task, either by asking Claude to set one up or by opening Scheduled in the sidebar. A task for Mondays at 9am can re-read the guidelines folder and the Figma library, draft an update to /on-brand and give you a short changelog of what the update enforces differently. If the task uses a folder on your computer, leave the computer on and awake with the Claude desktop app open.